To check the breaks and quiet times you set up in Claude, open the settings themselves, because an export of your data won't list them. Claude data exports exclude your break reminder and quiet hours settings, just as they exclude the record of the time you have Claude open. You'll find both settings under **Settings > Wellbeing**; in the older Settings layout, they are under **Settings > Time and focus**.